**Q: Can I have both schema-valid tool inputs and a live preview of those inputs as Claude types them? Messages API.**

Those are two features, and combining them has a caveat. Strict tool use makes the inputs Claude passes to a tool follow that tool's JSON Schema. Fine-grained tool streaming sends a tool's input to your client while Claude is writing it, skipping the step where the server first buffers the JSON and checks it.

The caveat depends on the model. On models later than Claude 5.5, a strict tool's input can show up in larger parts, or even all at once. If your preview assumes a steady trickle of small fragments, build it to cope with one big chunk for strict tools on those models.